**Q: I figured more context can't hurt, so after compacting I put the summary first and also resend a few of the summarized messages behind it. No errors so far. Is that fine?**

No, and the lack of an error is misleading. With Claude API on-demand compaction (beta `compact-2026-09-04`), summarized messages re-sent after the `compaction` block can pass silently. The model then sees that content twice, once in the summary and once verbatim.

On a model with preserved thinking, where replayed thinking blocks are checked against the conversation before them, there is a second cost: the thinking in those re-sent messages and after them becomes invalid. Once you adopt the block, keep nothing else from the messages you sent for summarizing. Removing them is your code's job.